**Our Claude Managed Agents allowlist has grown for months and nobody remembers why half the hosts are on it. What's the recommended practice?**

Follow the principle of least privilege. For cloud environments in Claude Managed Agents (beta), that means three things: use `limited` networking with an explicit `allowed_hosts` list, grant only the minimum network access that the agent requires, and audit the allowed hosts regularly. Your list is due for that audit, so check each host against what the agent needs today. An agent that calls a single API can be configured this tightly in the Python SDK:

```python
environment = client.beta.environments.create(
    name="api-access",
    config={
        "type": "cloud",
        "networking": {
            "type": "limited",
            "allowed_hosts": ["api.example.com"],
        },
    },
)
```